How long should a script pause after Claude's API says it is too busy, and how many times should it try again? The maintainer of a knitting-pattern converter is about to hard-code a fixed sleep and a counter.

Neither is necessary with the Anthropic Python SDK. For errors that it retries, such as 429 Too Many Requests, 5xx server errors, timeouts and connection errors, the default is the first try plus up to two retries. That makes three attempts at most.

The pause between attempts is chosen in one of two ways. If the response carries a `retry-after` header, the SDK waits as long as that header says. Otherwise it uses a short exponential backoff, meaning a wait that grows from one attempt to the next. The `max_retries` option, which defaults to 2, changes the number of retries.